**Q: Mean or worst-case? One eval of my Claude API file-management agent tracks both summary quality and whether it ever wipes a user's folder.**

Use both, one per question. Aggregation, the way per-case scores roll up into a result, should match what you are asking. Summary quality is a typical-case question, and the mean is right for it. Wiping a folder is a rare high-stakes behaviour, the category that covers data deletion and irreversible actions, and it calls for fail-on-any or worst-case aggregation. A mean gets diluted by easy cases: one wrongful deletion among 200 cases still averages to 99.5%, while fail-on-any marks the run as failed as soon as that deletion occurs.